# Exercises with solutions: reading flagged messages in time

These problems use the beta Safety Cases API, through which an organization reads the flagged messages that a Safety Case from Anthropic lists in `transcripts`.

**1.** A message has `created_at` of `2026-11-23T17:58:12.482913Z`, and its case is still open. What is the latest possible `content_expires_at`, and is it safe to wait until then?

*Solution.* The ceiling is 28 days after the message's own creation: `2026-12-21T17:58:12.482913Z`. The open case adds nothing to it. Waiting is unsafe because the message can stop being readable before that time, so read and save it when the case arrives.

**2.** A `transcripts` entry has `item_id` `msg_01XFDUDYJgAACzvnptvVoYEL`. Fetch it with the Python SDK.

*Solution.*

```python
import anthropic

client = anthropic.Anthropic()
item = client.beta.compliance.review.items.retrieve("msg_01XFDUDYJgAACzvnptvVoYEL")
print(item.to_json())
```

**3.** The saved result has no thinking blocks, and an attached document appears as a placeholder. Is the read corrupt?

*Solution.* No. Anthropic strips thinking blocks and can substitute resized images or a placeholder for an image or document. It also redacts MCP server tokens and shortens some URLs to their host.

**4.** On Claude Platform, two flagged messages come from sessions on Anthropic's Claude Managed Agents service. One read succeeds and the other returns 404. Where is each session's ID?

*Solution.* For the successful read, it is in `details.content`, located the same way as in a Transcript file. Some flagged messages from these sessions return 404, and for those the ID comes from the Transcript file in the workspace's Case bucket.